During a design review, a site reliability engineer named Kwame asks what actually happens when a coding session on the company's own machines calls the internal build service without holding its key. With the self-hosted Agent Proxy for Claude Code, in beta since December 18, 2026, two steps take place. First, the proxy checks the request with Anthropic's servers; it does this for each request. Second, if the request is allowed, the proxy adds the organization's credentials to it. That division is how Claude Code sessions on self-hosted runners can use internal APIs and tools without being given the services' credentials. Kwame also records that the proxy runs in the company's network as a Linux program, and that some session data, including request details that can contain cookies or API keys, reaches Anthropic.